**Using a hardware security key for Remote Control verification**

On a computer lacking Face ID, Touch ID, and Windows Hello, a member still needs some way past the verification prompt for a Claude Code Remote Control session. A hardware security key works in a browser, provided it was added as a passkey beforehand; signing in again is the alternative there. For Claude Desktop on such a machine, the route is a new sign-in when the prompt appears. These are the Trusted Devices rules for members with no platform authenticator.